**I believe the `/comps` workbook uses blue for inputs and black for formulas. Is that so, and what other spreadsheet rules apply?**

You have the colors right. The quality checklist of the `/comps` command in anthropics/financial-services, which builds a comparable company analysis in Excel, states "Blue = inputs, Black = formulas." Two further conventions sit beside it. All formulas must reference cells, with no hardcoded values in them. Hardcoded inputs do exist in the workbook, and every one of them needs a cell comment giving its source. Claude is told to check these items before delivering the file.